Months ago, Claire added a command-blocking script to her firm's research server and confirmed that it worked in Claude Desktop SSH sessions. The company is now about to roll out centrally delivered Claude Code configuration, and she assumes her earlier work is unaffected.

It may be affected. Her script runs as a hook in the remote machine's managed settings file. Once server-managed settings or a Claude Code mobile device management (MDM) policy arrive, Claude Code by default selects one managed source by rank and ignores most keys in lower-ranked sources.

Whenever an organization starts delivering either one, Claire rechecks how the managed settings combine and confirms that Claude Code still applies the file or policy holding the hook. Then she tests again: she adds a word to the script's block message, starts a new SSH session as an affected user, tries a harmless blocked action, looks for the word, and removes it.